**We're a large company on Claude Enterprise, and people complain that their limit increase requests sit unanswered for days. Why does that happen, and can we handle them in our own ticket system?**

The delay usually comes from a split in responsibility. Approvals for spend cap increases sit with your Owners, but the budget usually sits with someone else, so in-product requests can sometimes wait days for a decision.

Yes, you can move them. Large organizations commonly route cap increase requests through their own ticketing. The Spend Limits API makes that workable because it can list, approve and deny requests as well as set limits. It is part of the Claude Enterprise Admin API, which is in public beta.